**Computed thinking budget gets rejected on short requests**

*Our code sets `budget_tokens` to a quarter of `max_tokens`. With `max_tokens` at 2000, the Claude API returns `thinking.enabled.budget_tokens: Input should be greater than or equal to 1024`. Why only on these calls?*

A quarter of 2000 is 500, which falls under the floor. Extended thinking requires `budget_tokens` of at least 1,024, and anything smaller produces that 400 `invalid_request_error`. Exactly 1,024 is allowed, so clamp your formula to that value:

```json
{
  "max_tokens": 2000,
  "thinking": {
    "type": "enabled",
    "budget_tokens": 1024
  }
}
```

After clamping, check the other side as well. Unless interleaving is in effect, `max_tokens` must remain greater than the budget, or a different 400 error comes back.